An engineer upgrades a bug-triage agent on Managed Agents from Claude Opus 4.5 to a newer model. His internal notes say the agent reasons within a preset token allowance, and he wants to know whether that description survives the upgrade.

It doesn't. Managed Agents chooses the thinking mode by model generation. On Claude 4.5 models it switches on manual thinking, in which Claude thinks against a fixed token budget that the developer can't alter. On models newer than Claude 4.5, Managed Agents uses adaptive thinking, so a manual thinking budget is no longer involved.

After the upgrade, the engineer should rewrite the notes to say adaptive thinking and set effort on the agent's model, the control for depth and cost on adaptive-thinking models. Sending `budget_tokens` isn't an option, because only the Messages API accepts a developer-set thinking budget.